**I'm new to administering Claude Enterprise. Besides the plan and Anthropic's approval, can anything about how our organization is configured stop us from using MCP tunnels in claude.ai?**

Yes. MCP tunnels in claude.ai aren't available under some compliance configurations, and the HIPAA configuration is one example. An organization with that configuration can't use a tunnel to add a private Model Context Protocol (MCP) server as a custom connector, even on the Enterprise plan.

HIPAA is an example of such a configuration, so don't treat it as the complete list. Find out which compliance configuration your organization uses before your infrastructure team plans a deployment. Since access comes only through your Anthropic account team, that request is a good moment to confirm that your configuration allows tunnels.